**Q: What actually happens between my question and the answer in a LlamaIndex ReAct agent? Does it pick one tool and stop?**

It can call several tools in sequence. A ReAct agent repeats four steps: Thought (its reasoning), Action (a tool name), Action Input (the tool's kwargs) and Observation (the tool's response). It keeps cycling until it can give an Answer.

The Claude Cookbook's LlamaIndex ReAct agent tutorial (March 2024), whose Python code sets the LLM to Claude Opus 5.5, shows a run with `add` and `multiply` tools on "What is 20+(2*4)?". The agent first called `multiply` with a=2 and b=4 and observed 8. It next called `add` with a=20 and b=8 and observed 28. It then noted that no more tools were needed and answered 28.